# Tracing one request through the Anthropic Ruby SDK's retry logic

Consider a Ruby script that calls the Claude API with a client left at its defaults. A default client has `max_retries` set to 2, which allows three attempts in total. The traces below follow three imagined calls.

**Call A: rate limit, then success.** The first attempt returns 429 Too Many Requests with a `retry-after` header. Since 429 is retryable, the SDK waits for the time that the header names and tries again. The second attempt succeeds, and the script sees only the message.

**Call B: a header overrules the status.** The first attempt returns a 5xx server error, which would normally be retried, but the response carries `x-should-retry: false`. The SDK obeys that header in place of the status code, stops, and raises a subclass of `Anthropic::Errors::APIError`.

**Call C: the network is down.** All three attempts fail to connect. With no `retry-after` value to follow, a short exponential backoff separates them. The script then receives `Anthropic::Errors::APIConnectionError`, whose `cause` holds the underlying exception. Its subclass `APITimeoutError` exposes `cause` in the same way.

The full default retry list is connection errors, timeouts, 408 Request Timeout, 409 Conflict, 429 Too Many Requests, and 5xx errors. To give one call more attempts and still report the root failure:

```ruby
anthropic = Anthropic::Client.new
begin
  anthropic.messages.create(
    max_tokens: 1024,
    messages: [{role: "user", content: "Hello, Claude"}],
    model: :"claude-opus-5-6",
    request_options: {max_retries: 5}
  )
rescue Anthropic::Errors::APIConnectionError => e
  warn e.cause.inspect
end
```

Building the client with `Anthropic::Client.new(max_retries: 0)` turns retries off as the default for all of its requests.